**Q: I'm new to Claude and I spend ages polishing my prompt, yet the first answer still isn't quite right. Am I doing something wrong?**

Probably not. A first prompt to Claude rarely produces a perfect result, and that is normal. Think of the opening prompt as the start of a conversation, not a one-shot request that has to succeed on its own. Effective users treat Claude's first draft as a starting point. They review what Claude produced, identify what is working and what isn't, and then refine from there.